**Already using the older Beautiful.ai connector. Anything to do before switching to the new plugin?**

Disconnect the old connector. The Claude marketplace listing for the new Beautiful.ai plugin, which builds and edits presentations with you in the chat, ends with this instruction: "Disconnect the old Beautiful.ai connector to avoid duplicate tools." The reason given is duplication, since keeping the earlier connector attached alongside the new plugin can leave you with duplicate tools. The advice applies to people who have the old Beautiful.ai connector set up, and removing that connection is the step the listing asks them to take.